`statuses[]` filters the results of the Claude API's List Invites endpoint (`GET /v1/organizations/invites`) by invite status. It is an optional array whose allowed values are `"accepted"`, `"expired"` and `"pending"`. The parameter can be repeated, and the values are OR'ed together, which means that an invite in any of the listed statuses is returned. This query string asks for pending and expired invites:

```
?statuses[]=pending&statuses[]=expired
```